**Is Code Review just another name for Claude Approvals? My team uses both terms and I can't tell them apart.**

No, they are different things. Code Review is a Claude Ship agent that can review each GitHub pull request automatically. Claude Approvals, also part of Claude Ship, is a pull request check that follows a policy file, `.claude/approvals.yml`, and reports who still has to approve. Approvals is in public beta for Claude organizations on Team and Enterprise plans.

The two do interact. A policy can, for example, ask for only one person on test fixtures once Code Review passes. Also, automatic Code Reviews normally stop on a pull request whose changed files are each under a directory with a policy file, unless a rule for those files names the `claude/code_review` classifier.